A developer building a desktop chat app wants a menu of ready-made message templates that come from a connected server, and she is unsure which call comes first. The Model Context Protocol (MCP), specification version 2026-07-28, calls these templates prompts and handles them in two stages.

Discovery comes first. Her app, acting as the MCP client, sends `prompts/list`, and the server answers with the list of prompts it offers, which she uses to fill the menu. Usage comes second. When a user picks an entry, the client sends `prompts/get` with that prompt's name and arguments, and the server returns the prompt content.

```json
{
  "jsonrpc": "2.0",
  "id": 2,
  "method": "prompts/get",
  "params": {
    "name": "code_review",
    "arguments": {
      "code": "def hello():\n    print('world')"
    }
  }
}
```

This example leaves out the `_meta` request metadata for brevity. Every real request MUST include the required `_meta` fields.